**Can my agent show the user something without finishing its turn?**

*New to this. My Claude Fable 5 agent runs asynchronously for ages, and I want users to get a drafted message partway through, word for word.*

Give it a send-to-user tool, a client-side tool you define whose input is a message for display. A long-running, asynchronous Claude Fable 5 agent calls it to surface text the user has to see exactly as written, and its turn carries on. Suitable content includes a deliverable like your drafted message or a generated code snippet, a progress report containing specific numbers, or a direct answer to something the user asked while the loop was running. Also instruct the model in the system prompt to use the tool, since Claude Fable 5 rarely calls it otherwise.